**Missing subagent messages in a Claude Code stream**

If expected messages from forked skills (skills running in a subagent) are absent from Claude Code's `stream-json` output, check the installed version. Nothing from a skill launched by giving `/<skill-name>` as the prompt? That takes v2.1.287 or later. Nothing from subagents a forked skill spawned, or from forked skills nested in a subagent or another forked skill? Those take v2.1.275 or later. For a forked skill that Claude launches with the Skill tool from the main conversation, `tool_use` and `tool_result` blocks take v2.1.86 or later, while its first `user` message plus text and thinking blocks take v2.1.265 or later.